A single key for an entire organization, or a key attached at the workspace level: these are the two ways a Google Cloud KMS key is applied in Claude as a customer-managed encryption key (CMEK). The workspace-level attachment belongs to Claude Platform. Organization-wide coverage, limited to one key, is how Claude Enterprise works.